**How many Terraform outputs should I expect from the Amazon S3 setup for Claude's Enterprise Frontier Safeguards, and what are they called?**

Eleven. The Terraform file that sets up a customer-held S3 bucket for Enterprise Frontier Safeguards (EFS) on Claude Platform ends with one ARN output for each of its seven IAM roles, plus four others.

- Role ARNs: `IngestRoleArn`, `ReadRoleArn`, `MaintenanceRoleArn`, `MediaErasureRoleArn`, `VerifyRoleArn`, `TranscriptsRoleArn`, `ReviewRoleArn`
- The bucket: `BucketName`
- The region of the bucket and key: `BucketRegion`
- The KMS key that encrypts the bucket: `KeyArn`
- The version of the file: `TemplateVersion`

These names come from the copy Anthropic publishes for review only. Your customer doesn't apply that copy. They run only the file from the **Connect storage** dialog box.